**Decision guide: does DuckDB Skills cover your task in Claude Code?**

A Claude Code user browsing the Claude plugin marketplace on claude.com will find an entry called DuckDB Skills. It is a plugin from the DuckDB Foundation, and its skills are powered by DuckDB. The questions below match common needs to the capabilities that the marketplace listing claims for it.

| Your question | What the listing says the plugin offers |
|---|---|
| Do you have a data file to look at? | A skill to read any data file |
| Is your data already in a DuckDB database? | A skill to attach the database and query it |
| Do you need to check how something in DuckDB or DuckLake works? | A search over DuckDB/DuckLake documentation |
| Do you want to find something from an earlier session? | A search over past session logs |
| Is a DuckDB extension missing or out of date? | A skill to install or update DuckDB extensions |

A yes to any row means that the task falls within the plugin's listed scope.

Several rows can apply to a single piece of work. Suppose that an analyst using Claude Code has a data file and a DuckDB database to compare. Reading the file and attaching and querying the database are both listed skills. If the analyst is unsure of a DuckDB feature, the documentation search applies, and if the work calls for an extension, the install/update skill applies. Should the analyst want to revisit work from an earlier session, the session log search is the matching skill.

All five capabilities belong to the one DuckDB Foundation plugin, whose listing is at https://claude.com/marketplace/plugins/duckdb-skills.